A software team lead has a planning meeting tomorrow, three projects scattered across chat channels, a new hire starting Monday, and decisions that were never written down. Anthropic lists four uses for the Slack connector, introduced on October 1, 2025 to let Claude search a Slack workspace from the Claude apps, and they map onto her week. Meeting preparation covers reviewing Slack discussions, pulling relevant documents and creating briefings with recent updates and key decisions. Project coordination means searching across channels to gather status updates, identify blockers and summarize progress. Onboarding support helps new team members understand ongoing projects by reviewing channel history, shared documents and related email threads. Creating documentation formalizes team discussions into documentation, pulling context from conversations and relevant background materials.